**How messages flow when Claude uses several tools**

A conversation with tools is built from messages, and an assistant message can be made of more than one block. A text block carries ordinary prose, such as Claude's explanation of what it is about to do. A tool use block, marked `"tool_use"`, is a request for the application to run a particular tool. One assistant message can hold both kinds at once, an explanation together with the call.

The Python code in the Claude Academy course on Claude with Google Cloud's Vertex AI deals with these messages through two functions. The first, `run_tools`, collects the `"tool_use"` blocks in Claude's message. For each block it calls the second, `run_tool`, which executes the named tool and returns the result.

A tool result does not have to end the task. In the course's reminder example, Claude received the result of a date calculation from `add_duration_to_datetime` and then continued with a further message, containing text and a new tool use block for `set_reminder`. Chaining calls in this way lets a complex request be completed one step at a time, with a later call using the output of an earlier one.

None of this sequencing has to be rewritten for each task. After the basic infrastructure from the course has been built, it passes the messages, formats the tool results and manages the conversation flow automatically, which makes it easy to build assistants that perform multiple related tasks in sequence.